**What projects does the Code with Claude London session about code becoming a commodity actually cover?**

The session is titled "When code is a commodity, what actually matters in product development", and its description on claude.com names three real builds. One is a SaaS (software as a service) product built in 10 days. Another is a multi-city community built on MCP integrations, MCP being the Model Context Protocol for connecting AI applications to outside tools and data. The third is an enterprise advisory pipeline. The 10-day figure is given only for the SaaS product, and the description states no build time for the community or the pipeline.